A restaurant-management suite has two Claude features. One turns a supplier list into a menu layout at the press of a button. The other is a box where chefs type whatever they like and read Claude's reply. The team wants to know whether every restaurant has to qualify before its safety data can be kept in the suite's own storage.

Enterprise Frontier Safeguards (EFS), a beta on select models, puts that data in a bucket held by the vendor or its customer. The word that matters here is "promptable": an offering is promptable when end users can send open-ended prompts and get open-ended output. Anthropic provides a test for promptable and non-promptable offerings, and the team should apply it, since the result affects which customers must be eligible for EFS. With a promptable offering, each customer must be eligible, even when the vendor holds the key and bucket.